**Why a commerce agent's history must stay clean and append-only**

Two ways of altering a stored conversation cost cache hits. If an earlier message is edited or removed, the cached messages span is rewritten and the thinking blocks a model signed over the conversation become invalid. If the moving cache breakpoint is written into storage instead of being applied only to the outgoing request, markers pile up at a rate of one per turn. Both warnings come from the commerce-prompt-caching skill in Anthropic's commerce-builder plugin, which calls that moving breakpoint the rolling marker.